Suppose `claude-fable-5` reads 535 input tokens, declines with no output, and server-side fallback (the Claude API's beta retry on another model) gets an answer elsewhere. The declined try is recorded like this:

```json
{
  "type": "message",
  "model": "claude-fable-5",
  "input_tokens": 535,
  "output_tokens": 0,
  "cache_read_input_tokens": 0,
  "cache_creation_input_tokens": 0
}
```

A second object with the same six fields follows, with `"type": "fallback_message"` and the answering model's ID. In this example it shows 412 input and 264 output tokens, matching the top-level `usage`. Both objects sit in the array `usage.iterations`.